`### Approved normalizations` is a heading in the plant config profile of Claude for Manufacturing, a plugin in the anthropics/claude-plugins-official repository. It sits directly below the ERP scope, the part of the profile that records how the plant's ERP is set up. The `data-consolidate` skill appends to it on each yes, so the entries under the heading grow by one addition every time approval is given.